**Seed trays, stock checks and a second question**

A plant nursery wants an assistant that looks up how many seedlings are on hand, weighs the result, and then decides what to look up next. Staff also come back in the same chat with "what about the other greenhouse?" and expect the earlier line of thought to carry over. The developer wants a working model to start from on the Claude API.

The closest match among Anthropic's thinking examples is "Build an agent that thinks across tool calls." It builds a small inventory agent with two behaviors. First, the agent reasons between tool calls, which covers weighing one stock count before requesting another. Second, it keeps its reasoning from one turn to the next, which covers the follow-up question. The developer can build the example agent, then adapt it to the nursery's own stock lookups.